**Migrating prompts to Claude Opus 5.6**

Claude Opus 5.6 (`claude-opus-5-6`) calls for a conservative prompt migration. Prompts that already run on Claude Opus 5.5 should stay in place, with edits made only where you observe one of the behaviors that Anthropic's Opus 5.6 prompting guide describes, such as an agent reading more documents than a task needs. Prompts written for a model earlier than Opus 5.5 take one extra step: read the guide Prompting Claude Opus 5.5 first.